# Troubleshooting: Claude Tag isn't using PagerDuty

**Symptom:** An admin has added the PagerDuty connector to Claude Tag, but Claude doesn't bring in incidents or on-call schedules when asked in a channel.

**Check whether the connector is live.** Go to a channel where the connector is on, open a new thread, and send this message:

```text
@Claude what can you access from this channel?
```

Claude replies with a list, and PagerDuty is on it once the connector is live.

**Check how old the thread is.** Threads started after the connector was added pick it up on their own. A thread that already existed needs a prompt: ask Claude to use the service by name, for example "@Claude use PagerDuty to see who is on call."

**Check the service region.** The connect form's **Allowed websites** field is preset to `api.pagerduty.com`. That is not the host for PagerDuty accounts on the EU service region, which use `api.eu.pagerduty.com`. Compare the field's value with your account's region.

**Check that you are looking at the right integration.** The Claude Tag connector for PagerDuty calls PagerDuty's HTTP API directly. It isn't an MCP server, so there is no MCP server to inspect for this connector. It also isn't a member's personal claude.ai connector, which means that a teammate's own connector is a separate thing from the one an admin adds under **Organization settings > Claude Tag > Claude's connectors**.